**Pause, resume, and run on demand from Claude's Scheduled page**

Claude's **Scheduled** page, available in the left sidebar, under **Explore**, or at claude.ai/scheduled-task, includes controls over when a scheduled task runs. You can pause a task, resume one that is paused, or run a task on demand without waiting for its schedule. Scheduled tasks are recurring jobs that Claude carries out for you, such as a morning briefing or a Friday report, and they come with the Pro, Max, Ultra, Team, and Enterprise plans.